# Blocks versus degrades in the downtime record contract

The downtime record contract (version 3) of the claude-for-manufacturing plugin, in Anthropic's claude-plugins-official repository, tells the skill `daily-production-report` how to handle incomplete or unconfirmed records of machine stoppages. Each situation is marked either as one that blocks or as one that degrades, where the report carries on and states the limitation.

**Situations that block**

| Situation | Treatment |
|---|---|
| `production_day` missing | Blocks that row. The row cannot be attributed to a day, and a guess would move output between days. |
| `started_at` naive (no time zone) or unresolved | Blocks that row, per rule 4 of the shared contract rules. |
| `safety_flagged` missing | Blocks. The flag is treated as unknown, the report says so, and it is never read as false. |

**Situations that degrade**

| Situation | Treatment |
|---|---|
| No downtime records at all | The report says downtime data was not available. An empty section is never rendered, since it reads as no downtime. |
| `reason_code` absent or heavily "Other" | The coverage problem is reported as a finding. |
| `diagnosis_state` is `advisory` | The cause is attributed as proposed, never as established. |
| `technician_step` is `skipped` or `pending` | The report and the dashboard both say which, next to the cause. |
| `safety_reason` missing on a version 2 record | The flag is shown with a statement that no reason was recorded. |

The two safety fields land on opposite sides: a missing flag blocks, while a missing reason on a version 2 record only degrades.

The reason code row depends on the producer's restraint. Codes arrive unnormalized from the skill `breakdown-diagnosis` because cleaning them up on emit would erase the inconsistency that the report is meant to surface.